Flashing firmware onto a test drone takes several minutes, and the hardware team's agent on `claude-opus-5` does it through the bash tool. The engineers want Claude to review flight logs during that time.

Async tools on the Messages API let an application reply to a slow call with `status: "running"` and send the real result later. Bash is an Anthropic-schema client tool, though, like the text editor, memory and computer use tools, and calls to those can't be async. The slow command needs its own custom tool:

```json
{
  "name": "flash_firmware",
  "description": "Flash firmware onto one test drone. A run takes minutes.",
  "input_schema": { "type": "object", "properties": { "drone": { "type": "string" } }, "required": ["drone"] }
}
```

The application runs the command, answers this call with a running result, and declares `{ "type": "wait_20261101", "name": "wait" }` in `tools`.